Extending what an agent is able to do is one step in defining it for Claude Managed Agents (beta). A developer working visually has a pre-built agent toolset available and can use MCP tools as well. Both are configured through the Tools field of the Claude Console agent builder. A test session in Console's inline session runner can then show whether the tool selection produces the expected behavior.